**A Claude Managed Agents session that stops on its budget**

When a session (one run of a hosted agent) reaches its budget, it goes idle without being finished for good. Just two actions bring it back: changing the budget or removing it. The client's event loop should exit in this situation, though the code shouldn't record the session as permanently ended. Claude Managed Agents signals the case with `session.status_idle` carrying the `stop_reason` `budget_reached`.